**Q: I'm new to the Security posture page in claude.ai. People keep mentioning the "comment" on an attestation. Is that some discussion thread attached to the control?**

No, it is a written answer. An attestation records how your organization stands on a security control, and the Security posture page can ask a question while someone is attesting. The written answer that gets saved with the attestation is what Anthropic calls the comment.

Anthropic stores the comment as one of the two parts of a control's latest attestation. The other part is the fields, which hold details such as the control, the value (Completed, Accepted risk, or Failed), and the account of the person who attested.